**Worked example: matching a passport question to the Superpass plugin**

Suppose a person holds a passport in one hand and an iPhone in the other and asks, "Where is the chip in my passport?" This example traces how that question lines up with Superpass, a Claude marketplace plugin.

*Step 1: check the subject.* Superpass exists to explain where the chip sits in a passport or ID card and how an iPhone can read it. The question is about chip location in a passport, so it falls within that subject. The same question about an ID card would fit equally well.

*Step 2: look at the parts.* The plugin includes two components. One, called Superpass, connects to mcp.superpass.me. The other is named superpass-passport.

*Step 3: find the part whose description fits.* The description of superpass-passport says to use it when the person asks where the chip is in their passport or ID card, which is what this person asked.

*Step 4: consider the follow-up.* The person might next ask, "How should I hold my iPhone to read it?" According to its description, superpass-passport answers that too, since it covers both the position of the chip and how to hold an iPhone to read it. Its answers come from Superpass's research.